**Questions from non-lawyers using the entity-compliance skill**

The entity-compliance skill is part of the corporate-legal plugin in anthropics/claude-for-legal. These answers apply when `## Who's using this` in the plugin's CLAUDE.md gives the role as Non-lawyer.

*Can I check deadlines without attorney review?* Yes. `/corporate-legal:entity-compliance --report [--days 30|60|90|180]` shows upcoming deadlines and overdue items, covering the next 90 days by default. Deadline reports and tracker reads sit outside the skill's filing gate.

*What happens when I try to record a filing?* Claude is told to ask whether an attorney or a qualified registered agent has reviewed it. A new `last_filed` date is entered only after an explicit yes.

*What do I get if the filing has not been reviewed?* The skill has Claude prepare a brief for an attorney with five parts:

- The entity, jurisdiction, filing type and due date.
- The tracker's record of the last filing: date, fee, and the officer/director information last reported.
- Open questions: whether officer/director information is still accurate, and whether the registered agent or principal office has changed.
- What could go wrong: out-of-date officer information, a missed deadline triggering franchise tax or dissolution, or a fee calculation error.
- What to ask: whether a filing is needed this year, whether charter amendments or officer changes must be reflected, and who should sign.

*How do I find a lawyer?* Contact the professional regulator for a referral service. In England & Wales that is the SRA or Bar Standards Board; in the US, the state bar; in Scotland, Northern Ireland, Ireland, Canada or Australia, the Law Society; elsewhere, the jurisdiction's equivalent.